An IT administrator at a publishing house plans to turn on a workload identity federation rule for the editorial workspace, and he intends to use the Admin API key saved in his scripts. That key is the wrong kind of credential for this job.

The Claude API's Add Federation Rule Workspace endpoint (`POST /v1/organizations/federation_rules/{federation_rule_id}/workspaces`, in the beta organization API) does not take Admin API keys. It requires an OAuth access token with the `org:admin` scope, and there are two ways to get one. He can log in and request the scope:

```bash
ant auth login --scope org:admin
```

Alternatively, the token can come from a workload identity federation rule. Either way, he sends the resulting token in the `Authorization: Bearer` header in place of the Admin API key.